An agent identity token is a short-lived JSON Web Token (JWT) that a self-hosted Claude Managed Agents server signs. It names one agent and travels with that agent's MCP calls. The MCP server or gateway on the other end, called the receiver, verifies it against public keys that you publish and can then give that agent its own access. Order matters during setup: configure the receiver to accept an agent's tokens first, because an agent that starts sending them earlier can see its calls fail.